A backend developer at a travel-booking startup is modelling API responses in typed code. She needs to know how to tell whether a user profile has its own encryption key switched on for Claude on Google Cloud's Agent Platform, and what to send to change that.

In the beta Claude API's Google-managed data controls, the customer-managed encryption key control is `BetaGoogleManagedCMEKControl`. It is a union of `BetaGoogleManagedCMEKDisabled` and `BetaGoogleManagedCMEKEnabled`, discriminated by `type`, meaning the `type` field tells her which of the two she has received.

Setting the `cmek` control uses a separate union, `BetaGoogleManagedCMEKControlParams`. It is either `BetaGoogleManagedCMEKDisabledParams` or `BetaGoogleManagedCMEKEnabledParams`, also discriminated by `type`. Her code therefore needs two branches when reading the control and picks one of two parameter shapes when writing it.